Someone who has deployed a Claude Enterprise MCP tunnel on Kubernetes with Helm and now wants to change an option works with values for the chart and settings for the proxy, the part that connects to MCP servers. Hostnames, ports, and forward proxy settings sit elsewhere, under Network requirements. For the proxy's own settings and the chart's values, the topic to consult is Configuration.